**Q: Some finished sessions vanished from agent view and there's a "… 7 more" line instead. Were they deleted?**

They're still there, just folded. Claude Code's agent view gives the live groups their room first, and the `Completed` group takes whatever vertical space remains. Completed sessions that don't fit on screen collapse into a `… N more` row, where N is the number hidden.

On a short terminal the header also shrinks to one summary line. That keeps sessions that are working or need your input visible when space is tight. Agent view, opened with `claude agents`, is a research preview, so the layout may change as it evolves.